"Changes first, then configurations" is the order of cuts when the budget of a measured latency search on a Claude API workload can't hold all combinations, the sets of changes switched on together. Among changes, those with the largest measured effects survive, along with any that moved the second wait, the one tracked beside the chosen wait. Configurations (model, effort and thinking settings) are cut next, keeping the best one for each of the two results: at no more than today's cost, and within the cost limit.